**Stuck on `slack_workspace_id` for a Claude Tag Bundle. Where do I get the value?**

Call List Slack Workspaces in the Claude Tag API (beta, Claude Enterprise organizations only). It gives you the workspace's ID, which starts with `slws_`. Send that in a target of type `slack_workspace`, shown here with the Python SDK:

```python
import anthropic

client = anthropic.Anthropic()

target = client.beta.organization.claude_tag.bundles.targets.create(
    "capp_011CZkZjLP1cWxj5EtMmdgbq",
    target={
        "type": "slack_workspace",
        "slack_workspace_id": "slws_011CZkZnWa7xPc3uJfZe5LgT",
    },
)
```

The `capp_` argument identifies the Bundle, the named set of access you're granting. Consider the reach before running this: a Bundle on a workspace also applies to the workspace's channels, public ones included, and channel members can use it through Claude. Sensitive Bundles should go on private channels only.